# What Claude Platform on AWS is, and what Claude Code needs to use it

Claude Platform on AWS is the Claude API operated by Anthropic, combined with three AWS services: AWS authentication, access control through IAM, and billing through AWS Marketplace. Requests go directly to Anthropic's API. As a result, the models and API features match those of the Claude API and arrive on the same release schedule.

A subscription through AWS Marketplace provisions a new Anthropic organization tied to the subscriber's AWS account. That organization is separate from any Anthropic organization the company already has, and credentials do not transfer between the two. Claude Code must therefore be given the workspace ID and API keys of the AWS-linked organization. Values from a pre-existing Claude Console account are the wrong ones.

Four things come before any Claude Code configuration:

1. An active Claude Platform on AWS subscription through AWS Marketplace.
2. A workspace in the AWS-linked Anthropic organization, and its workspace ID.
3. Either an IAM principal with permission to invoke the Anthropic service, or an API key scoped to the workspace.
4. For SigV4 authentication, in which requests are signed with AWS credentials, those credentials in the environment, in `~/.aws/credentials`, or from an attached IAM role.

The AWS CLI is required only for the SSO login flow.

Matching API features does not mean matching Claude Code features. Some Claude Code features are unavailable on Claude Platform on AWS, and some work differently there. The platform can also be used in the **Code** tab of the Claude Desktop app, through a deployment of Claude Desktop on 3P with Claude Platform on AWS.